Marisol runs a bakery. She has just signed off on last month's books and wants something she can email to her accountant, and she needs to know where it will end up on her computer.

The month-end-prep skill in Anthropic's Small Business plugin produces that handoff in Step 8 as a close packet, which is a pair of files named for the month being closed:

```
close-packet-[YYYY-MM].xlsx
close-packet-[YYYY-MM]-summary.pdf
```

The spreadsheet holds the profit and loss data, the reconciliation and any outstanding flags. The PDF is a one-page summary. The skill tells Claude to save both files to the Desktop, or to a path the user specifies, and then confirm the file locations. If Marisol keeps a folder for her accountant, she can name it and both files go there.